**Which Local Falcon tools deal with locations?**

Two tools in the Local Falcon MCP server's Claude marketplace listing are location tools:

```
listAllLocalFalconLocations
getLocalFalconGoogleBusinessLocations
```

The first refers to Local Falcon locations in general, and the second names Google Business locations specifically. Both belong to the plugin that connects Claude to your Local Falcon account. Locations also matter elsewhere in the plugin: its scheduled campaigns span multiple locations and keywords, and Falcon Guard, the feature that monitors Google Business Profiles for unwanted changes, has its own tool named `addLocationsToFalconGuard`.